Price changes on a network of vending machines go through a function in the operator's Rust service, and the developer currently fires it the moment the agent mentions it. Claude Managed Agents (beta) treats such a function as a custom tool, and there are just two correct moments to execute one.

The first is right away, when the `AgentCustomToolUse` event has an `evaluated_permission` of `Allow`. The second comes later: the permission was `Ask`, the client approved, and the server has echoed that approval as a `UserToolConfirmation` event whose `result` is `Allow`. Approving alone is not yet the cue to run.

At either moment, send the `String` output back:

```rust
// UserEvent is BetaManagedAgentsEventParams; send is your helper around events.send
let output: String = run_custom_tool(&call.name, &call.input);
send(UserEvent::user_custom_tool_result(&call.id, output)).await?;
```

`run_custom_tool` is your code. Skip it for any call that already has a result, which a `UserCustomToolResult` event reports.